**Q: I've heard Claude Ship is a single new agent and that it catches every bug before merge. Is that right?**

No, on both points. Claude Ship has three parts. Code Review is already generally available, and two new agents, PR Steward and Claude Approvals, are in beta. Working together, they carry a pull request through review, then fixes, then an approval decision, so that teams don't have to manage each step by hand. As for catching everything, Anthropic says plainly that Claude Ship uses AI and may miss bugs, security vulnerabilities, or other issues. A pull request that has passed through Claude Ship can therefore still contain problems that it did not find.